**Porting note: one proxy, three JavaScript runtimes**

A script that calls the Claude API with the Anthropic TypeScript SDK was written for Node.js and now has to run on Bun and Deno too. Its traffic goes through a proxy at `http://localhost:8888`, and that setting needs different code on each runtime.

All three versions use `fetchOptions`, an object of `RequestInit` options that adjusts requests while leaving the `fetch` function in place. It can be given when the client is created or on a single request, and the request's options override the client's. The proxy options inside it are specific to each runtime.

The Node.js original uses the key `dispatcher` with a `ProxyAgent` from the `undici` package:

```bash
npm install undici@7
```

```typescript
import * as undici from "undici";

const client = new Anthropic({
  fetchOptions: { dispatcher: new undici.ProxyAgent("http://localhost:8888") }
});
```

Keep the `@7` in the install command. The SDK uses the built-in `fetch`, and on Node.js 22 and 24 a `ProxyAgent` from `undici` 8 doesn't work with it.

The Bun port replaces the agent with a plain URL under the key `proxy`:

```typescript
const client = new Anthropic({
  fetchOptions: { proxy: "http://localhost:8888" }
});
```

The Deno port builds an HTTP client that holds the proxy URL and passes it under the key `client`. The SDK import carries the `npm:` prefix:

```typescript
import Anthropic from "npm:@anthropic-ai/sdk";

const httpClient = Deno.createHttpClient({ proxy: { url: "http://localhost:8888" } });
const client = new Anthropic({
  fetchOptions: { client: httpClient }
});
```